After an update, Kenji, a data analyst, noticed that the top option for how hard the model works had disappeared from Claude Code, and so had the icon that used to stay on screen. He also wished he could change the setting without waiting for a reply to finish.

The setting is the effort level. Claude Code 2.1.72 simplified it to three levels, low, medium, and high, and removed max. That release introduced new symbols for the levels (○ ◐ ●) and replaced the persistent icon with a brief notification. To reset to the default, Kenji runs:

```
/effort auto
```

His second wish was met one release later. Claude Code 2.1.73 improved `/effort` so that it works while Claude is responding, matching the behavior of the `/model` command.